**Syntax for allowing and blocking tools in claude-code-base-action settings JSON?**

Put a `permissions` object in the JSON you pass to the action's `settings` input, with an `allow` list and a `deny` list of tool names. The inline settings example in the Claude Code Base Action README permits `Bash` and `Read` and denies `WebFetch`:

```yaml
- name: Run Claude Code with inline settings
  uses: anthropics/claude-code-base-action@beta
  with:
    prompt: "Your prompt here"
    settings: |
      {
        "permissions": {
          "allow": ["Bash", "Read"],
          "deny": ["WebFetch"]
        }
      }
    anthropic_api_key: ${{ secrets.ANTHROPIC_API_KEY }}
```

The `permissions` key is one of the Claude Code settings options the action supports, described in the README as tool usage permissions. It sits at the top level of the settings JSON, beside keys such as `model`, `env` and `hooks`.